A Claude Messages API request can get a cache hit at a block that it never marked, yet it cannot store anything at such a block. If yesterday's code marks block 24 and an unexpired entry from a previous request exists at block 18, the read succeeds at 18, since that position falls inside the 20 that are checked, while the new entry lands at 24 only. This asymmetry comes from two rules of Claude prompt caching: writes occur solely at `cache_control` breakpoints, and reads use the lookback window to find prior writes.